To retire a Claude Managed Agents (beta) environment so that no new session starts on it, while keeping it as a read-only resource, archive it. In the Python SDK:

```python
client.beta.environments.archive(environment.id)
```

Removing the environment is a different call, `client.beta.environments.delete(environment.id)`. To see what exists before choosing, `client.beta.environments.list()` lists environments, and `client.beta.environments.retrieve(environment.id)` fetches a specific one by its ID.